**Just joined the team and inherited a ticket that says only "403 `user_profile_not_billable`". In what order should I investigate?**

This Claude API error comes from Claude Platform OAuth linked billing (beta), which charges requests to a customer's linked organization. Go in this order:

1. **Credential:** the request must use your app's operator service account or a customer's access token.
2. **Operator-only authentication:** if it's off, only the customer's own access token can bill them.
3. **The customer's organization:** it must pay Anthropic directly and have billing set up. Ask the customer.

Hold off on requesting a relink until you know the cause, since linking the same organization again can fix only the second item. When the customer shows as **Linked** and the request is correct, send a refused request's ID to Anthropic support, or to your Anthropic account team if you have one.